A freelance designer has been making a mockup inside Claude and wants a few friends to say what they think of it before it goes any further. Searching the Claude marketplace on claude.com, she finds dot., a plugin whose listing sits under the name "leaveadot". Its tagline states the purpose directly: "Get feedback on anything you build in Claude." The listing frames the workflow in two steps, "Build something in Claude. Get feedback in seconds." To start using it, she selects the "Add to Claude" button on the dot. listing, which opens in a new tab. After that, according to the listing, she can ask Claude for a review link that she passes to the people whose opinions she wants.